**I'm new to this. I've finished Lesson 1 of AI Fluency for Students, so how do I turn Claude into a study buddy, and how long will it take?**

Allow about 15-30 minutes. The Claude Academy course lays out this setup, which works with Claude or your preferred AI assistant:

1. Start a new conversation, or continue the one from Lesson 1.
2. If you are starting fresh, share your learning context document from Lesson 1.
3. Share the video transcripts from lessons 1 and 2, so the AI understands AI Fluency and the approach you are taking.
4. Explain that you want to configure it as a study buddy for ongoing use.
5. Specify that you want help learning, not completing assignments.

After that, you define its role, create study protocols and test it.